The SpecSheriff plugin in the Claude marketplace, built for spec-anchored development, includes three kinds of parts. One is a component named Specsheriff that runs on the user's computer. Another is a group of seven skills: spec, spec-adopt, spec-doctor, spec-init, spec-remove, spec-review and spec-settings. The last is a set of three hooks, named PostToolUse, PreToolUse and SessionStart.